**My colleague thinks Anthropic's bucket failure emails go only to organizations that have set up encryption keys. True?**

No key is needed. When a customer-owned storage bucket on the Claude API fails Anthropic's daily check or recovers, Anthropic usually emails the members whose role lets them manage encryption keys, such as `admin`. The role selects the recipients, whether or not you have a key.

Members who can manage encryption keys also usually get an email when a customer-managed encryption key fails or recovers. These emails accompany the `external_storage.*` and `external_key.*` events of organization webhooks (beta).

"Usually" matters here. Key emails might be missed when keys at several organizations start failing at about the same time.